**Windows user. Does Claude Code's critical-path check handle Remove-Item?**

`Remove-Item` is checked, but not by that check. The critical-path check in Claude Code is about two commands, `rm` and `rmdir`, and it looks for targets such as a drive root, your home directory or your working directory. PowerShell's `Remove-Item` and the removal built-ins of `cmd` go through checks of their own, which are separate. So when you read about which `rm` and `rmdir` targets count as critical paths, those rules describe the check on those two commands, while deletions made with `Remove-Item` or the `cmd` built-ins fall under their own checks.